A student building her first server drops a file's contents into a template message and leaves out the address and format, reasoning that the words are already there. A reviewer flags the message as incomplete. The rule comes from the Model Context Protocol (MCP), version 2026-07-28, and concerns embedded resources, which are server-side content placed directly in a prompt message.

An embedded resource can hold either text or binary (blob) data, and it MUST include three things: a valid resource URI, the appropriate MIME type, and either text content or base64-encoded blob data. A text example with all three:

```json
{
  "type": "resource",
  "resource": {
    "uri": "resource://example",
    "mimeType": "text/plain",
    "text": "Resource content"
  }
}
```

Her fix is to add `uri` and `mimeType` beside `text`. Had the file been binary, she would supply base64-encoded blob data instead of text, with the URI and MIME type still required.